**Q: I was going to POST an empty body to create a vault and let the API name it. That works, right?**

No, you have to supply the name yourself. On the Claude API's Create a Vault endpoint (`POST /v1/vaults`, Managed Agents beta), `display_name` is a required body parameter. It is a string that gives the vault, which stores credentials for agents to use during sessions, a human-readable name. Its length must fall between 1 and 255 characters, so an empty string is too short and 256 characters is too long. The smallest valid body looks like this:

```json
{
  "display_name": "Example vault"
}
```

The other body parameter, `metadata`, can be left out. The name you send is returned in the `display_name` field of the resulting `BetaManagedAgentsVault` object.